**The resumed session that ignores a new message**

Daniel's inventory agent left a tool call pending for later. The next day he resumes the session, types a follow-up question, and gets an error with no answer. The MCP server that provides the tool wasn't running.

In the Python Agent SDK, this shows up as a `ResultMessage` with `subtype="success"`, `is_error=True` and `stop_reason="tool_deferred_unavailable"`. It means the deferred tool was no longer available when the session resumed, for example because its MCP server wasn't connected. By default the call is still pending, and a prompt doesn't reach Claude. That holds whether the prompt was passed with the resume or sent afterwards.

Daniel has two ways forward. He can make the tool available and resume again without a prompt, in which case the pending call runs first. If he wants to continue without the tool, he drops the call.